To return a Claude API telemetry destination (a beta OpenTelemetry export resource) from a custom traces path to the default, where traces go to `endpoint_url` plus `/v1/traces`, an update sends `null` for the custom URL. The request headers registered for the destination survive a change made to that URL alone. At creation time, sending `null` is no different from leaving the field out. The field is `traces.endpoint_url`.